With the Allium connector for Claude, which queries and analyzes blockchain data, results can be kept and shared. The Claude marketplace listing says users can save results as Explorer queries, add charts, build dashboards, schedule refreshes, and share public links. Explorer query is the name the listing uses for the form in which results are saved.